**Q: I connected the TypeScript MCP server for Claude Managed Agents to Claude Desktop, but the chat keeps answering my questions itself and never passes them to my agent. Did I break something?**

Probably not. The setup guide (`skill.md`) in `managed-agents/mcp-server-typescript` of the anthropics/claude-quickstarts repository warns about this: without guidance, the frontend Claude, meaning the one you type to, will try to answer the user itself instead of relaying. The guide states this for the frontend in general and names no model version. Its recommended fix is "relay mode", a block of text placed in a Project's custom instructions. That text casts Claude as a frontend for a backend Managed Agent reached through the `managed-agents` MCP tools, so your words go to the agent and its reply comes back to you.